**`retryWithBackoff`**

`retryWithBackoff(fn, maxRetries = 3, baseDelay = 1000)` is a retry pattern for Zoom API calls in the common-errors reference of the partner-built Zoom plugin for Claude. It retries only errors with status 500 or above or status 429. Non-retryable errors, and the error on the final attempt, are rethrown. Each wait is `baseDelay * Math.pow(2, attempt - 1)` milliseconds plus random jitter of up to 1000 ms.

```javascript
async function retryWithBackoff(fn, maxRetries = 3, baseDelay = 1000) {
  for (let attempt = 1; attempt <= maxRetries; attempt++) {
    try {
      return await fn();
    } catch (error) {
      const isRetryable = error.status >= 500 || error.status === 429;
      
      if (!isRetryable || attempt === maxRetries) {
        throw error;
      }
      
      const delay = baseDelay * Math.pow(2, attempt - 1);
      const jitter = Math.random() * 1000;  // Add randomness
      
      console.log(`Retry attempt ${attempt} after ${delay + jitter}ms`);
      await sleep(delay + jitter);
    }
  }
}

function sleep(ms) {
  return new Promise(resolve => setTimeout(resolve, ms));
}
```